**Whose connection feeds a shared dashboard?**

When a colleague opens a dashboard that someone shared from Claude, the charts may be drawing on the colleague's connections to the data rather than the creator's. Every person who opens it loads the data through their own link to the warehouse or app. This is how Claude Data, on Pro, Max, Ultra, Team, and Enterprise plans, handles a shared dashboard whenever the beta feature called live sharing isn't in use for it.